# Comparing ways to shape Claude Tag's behavior in one channel

Suppose a Slack channel for release work needs Claude to follow a house style, take certain routine actions without being stopped, and use particular repositories. Claude Tag offers a different setting for each need.

| Need | Setting | Where |
| :- | :- | :- |
| Guidance that always applies | Custom instructions | Claude Tag admin page |
| Fewer permission stops | Auto mode allow rules | Claude Tag admin page |
| Default model, repositories, connections, plugins | Channel manager controls | **Configure** link |

**Custom instructions** are standing guidance attached to a scope (a channel, a workspace, or the organization), and Claude reads them in every session there. The house style fits here.

**Auto mode allow rules** address Claude's permission checker, which can flag or stop actions. A rule is a plain sentence that pre-approves such an action in the scope's sessions.

**Channel managers** can use the **Configure** link in the footer of a Claude reply to set the default model, repositories, connections, and plugins, but only for channels assigned to them.

Placement matters because of inheritance. A scope lacking its own setting takes its parent's, while a setting made on a channel wins over the workspace's. The release channel can thus run with different connectors, models, and instructions from a channel beside it. The admin page is at `claude.ai/admin-settings/claude-tag`.